**Attacking a proof instead of grading it**

To find holes in a competition proof, a new agent is launched for every cleaned solution and told to attack the argument, not to grade it. No tools are used, and the agent's context holds two things only: the problem statement and the solution stripped of the solver's thinking. The patterns it can run are listed in full in `references/verifier_patterns.md`, while its prompts come from `references/adversarial_prompts.md`. Anthropic's math-olympiad plugin defines this as step 4 of its math-olympiad skill.